**From a partial protocol to a full draft**

To turn Sections 1-7 of a clinical protocol into a complete draft, Claude is told to confirm first that Step 3 finished and then to calculate the sample size. After reading the protocol template and the shared guidance, it composes the operational and statistical material for Sections 8-11 and saves it. All sections are then joined together, and both the protocol metadata and the intervention metadata are updated. This sequence is Step 4, "Clinical Protocol Operations and Statistics", of the clinical-trial-protocol skill in Anthropic's life-sciences repository.